To remember which unlisted extras went out with each call to Claude, a concert-ticketing service keeps a separate Java map alongside every request. The map and the request keep drifting apart.

The built request can report those extras itself. In the Anthropic Java SDK, the builder of a params class such as `MessageCreateParams` has three methods for undocumented parameters, and each has a matching reader on the finished object. `putAdditionalHeader()` pairs with `_additionalHeaders()`, `putAdditionalQueryParam()` with `_additionalQueryParams()`, and `putAdditionalBodyProperty()` with `_additionalBodyProperties()`.

```java
import com.anthropic.models.messages.MessageCreateParams;
import com.anthropic.models.messages.Model;

MessageCreateParams params = MessageCreateParams.builder()
    .maxTokens(1024L)
    .addUserMessage("Describe the balcony seats")
    .model(Model.CLAUDE_OPUS_5_6)
    .putAdditionalHeader("Secret-Header", "42")
    .build();

System.out.println(params._additionalHeaders());
```

For security reasons, the `putAdditional` methods should receive trusted input data only. A value given to one can replace a value that the client sets, such as a header, and if the name was already set on the builder, the SDK can send both values.